A food delivery company keeps its agent database on a separate host, reached with a username and password. While reviewing the upgrade to self-hosted Claude Managed Agents 0.20.0, an engineer wonders what happens if some other machine pretends to be that database.

Such an impostor host can collect the database password. To prevent it, check that every connection string that uses a password contains one of these two parameters:

```
sslmode=verify-full
```

```
require_auth=scram-sha-256
```

The second has a condition: it works only if the database and any connection pooler in front of it support SCRAM authentication. Where that support is missing, `sslmode=verify-full` is the remaining choice.

Teams on Docker Compose have one exemption, since the Compose stack's own connection string needs no change. Any other password-based strings still need the check.